Customers of a furniture retailer write rambling, misspelled messages about late deliveries. The product manager, Aisha, tested candidate models on tidy made-up questions, and she wonders whether the winner will cope with real mail.

The audit checklist in `references/audit.md`, part of the eval-audit-and-sweep skill in Anthropic's cwc-workshops repository, asks Claude to take a handful of tasks from an eval (a scored test set) and compare them with the user's actual production traffic or intended use case. The reason given is that synthetic toy tasks often fail to predict behaviour on messy real inputs, and the reverse also holds. Where the test tasks and real usage obviously diverge, the checklist says to name the gap upfront, so that readers of the results can calibrate how far those results will transfer. For Aisha, that means stating that her tasks are cleaner than her inbox.